**Variable parts of the history-editing error message**

The history-editing 400 is what the Claude API returns when a `thinking` block is "bound to a different conversation", on models such as Claude Sonnet 5.6 and Claude Fable 5.2. Its fixed text can be followed by two additions. One names the beta header and appears when the request didn't send that header; the beta for the `thinking.block_binding` field is `thinking-binding-controls-2026-08-01`. The other names the first message that changed, and it is optional, so some responses lack it.